The maintainer of an open-source spreadsheet-formula explainer wants one default model. Users connect through whichever provider they have, and every request includes a token allowance for reasoning. Which model is listed for that setting on all of them?

Claude Haiku 4.5 is the only one. Extended thinking, the Messages API option that sets a budget with `budget_tokens`, is available for it on the Claude API, both Amazon Bedrock variants, Claude Platform on AWS, both Google Cloud offerings (Anthropic managed and Google managed) and both Microsoft Foundry hostings. In the Python SDK the parameter looks like this:

```python
thinking={"type": "enabled", "budget_tokens": 10000}
```

The budget must stay below `max_tokens`. Claude Opus 4.5 falls short as a default because Amazon Bedrock (the variant other than bedrock-runtime) and Microsoft Foundry hosted on Azure list only Claude Haiku 4.5. The feature is legacy, and Managed Agents doesn't let developers set a budget.